Revising a deck several times with Claude does not mean restating the brief each round. A user can point back to a layout that worked on one slide, or to a color chosen earlier, and Claude applies it. Edits move quicker and the slides stay consistent as a result. This works because the ongoing conversation with Claude holds the context of prior feedback for as long as the work continues.